**A `changed` event where nothing changed**

*Going through older Compliance API Activity Feed data, I found `org_security_control_attestation_updated` events with `action` set to `changed` but identical `status` and `previous_status`. I thought same-value saves were always `renewed`. Is my export corrupt?*

Check the date first. On or before October 23, 2026 (UTC), a `changed` activity could also record someone saving a Security posture attestation again with the same value. You can recognize these by two conditions together: `created_at` falls on or before that day, and `status` equals `previous_status`. Such an event is a same-value save, not a real change of value. If your reports count value changes, compare the two status fields for `changed` activities from that period instead of trusting `action` alone.